Noor, an identity engineer at a travel company, reviews the login settings for a new Claude Code deployment. She wants only company addresses admitted, and she knows her identity provider (IdP) leaves group membership out of the id_token it issues.

Four settings in the Claude apps gateway's `gateway.yaml` matter to her; the gateway is the self-hosted service that signs Claude Code users in through the IdP.

```yaml
listen:
  public_url: https://claude-gateway.internal.example.com

oidc:
  issuer: https://login.example.com
  allowed_email_domains: [example.com]
  userinfo_fallback: true
```

`listen.public_url` is required unless the host is a loopback address, and it is used for the IdP `redirect_uri` and the discovery document. `oidc.issuer` must serve `/.well-known/openid-configuration`. `oidc.allowed_email_domains` rejects id_tokens from outside the organization. `oidc.userinfo_fallback: true` is meant for IdPs whose id_token omits email or groups, as hers does, and is harmless otherwise.